A translation agency relies on a recurring calendar reminder: someone looks at a date, decides whether it is close enough, and refreshes the certificate on the VM linking its glossary MCP server to Claude. The reminder was snoozed twice last season, and the team wants a scheduler to take over.

The setup component of an MCP tunnel on Claude Platform (research preview) can make that decision itself. In a Docker Compose deployment with programmatic access, its `renew-cert` command accepts a threshold:

```bash
docker compose run --rm setup renew-cert --output=dir:/data --renew-before=720h
```

With `--renew-before=720h`, the command is a no-op whenever the server certificate has more than 30 days of validity remaining. That makes it safe to run on a fixed schedule from inside the `mcp-tunnel/` directory. Monitoring expiry remains the agency's responsibility.